`insert_text` holds the text that the `insert` command adds to a file in the Claude API's text editor tool (`text_editor_20250728`). The application places it after the line whose number is given in `insert_line`, in the file named by `path`. An `insert_line` of `0` means the beginning of the file. The `tool_use.input` below puts a comment after line 5:

```json
{"command": "insert", "path": "main.py", "insert_line": 5, "insert_text": "# helpers\n"}
```